To tell which organization and which agent (Claude's identity in a single Slack channel) sent a Claude Tag request to Google Cloud, read the subject of its identity token:

```text
wimse://identity.anthropic.com/org/<your organization ID>/agent/<agent ID>
```

The last segment identifies one agent. The segment after `/org/` is the organization ID, which the `tenant` claim repeats. Everything up to and including `/agent/` is what Claude's admin settings call the **Subject prefix**, and the **Issuer** shown with it is `https://identity.anthropic.com/agents`.